"Eligible" describes a configuration that can be chosen as a result in a measured latency search on a Claude API workload. A configuration is a model, effort and thinking setting, and it is judged together with the combination of changes it carries. Three conditions apply: it clears the quality bar, it holds any limit on the second wait (a wait tracked besides the chosen one), and its cost per task sits within the cost limit.